# Reading tile URLs and response headers by eye

Anthropic's Access Transparency transparency log (beta, served through the Compliance API) publishes its Merkle tree as tiles, in the open C2SP tlog-tiles format. A hash tile is a block of tree hashes, and it is the unit from which tlog-tiles clients compute proofs themselves. The route is `GET /v1/compliance/transparency_log/tile/{level}/{index}`.

**The path.** Tile addressing matches tlog-tiles exactly. That covers the grammar of `{level}` and `{index}`, the `x001/234` style of index that large trees need, and the suffix `.p/{width}`, which marks a partial tile, one that has not filled yet. A URL that ends in `x001/234` asks for a full tile, while one that ends in `x001/234.p/5` asks for a partial form.

**The body.** The content type is `application/octet-stream`. Inside are SHA-256 hashes of 32 bytes each, laid end to end, so a 160-byte body holds five hashes.

**The cache header.** This header differs between the two kinds of tile:

| `Cache-Control` value | Tile | Reason |
| --- | --- | --- |
| `private, max-age=604800, immutable` | Full | Its contents never change |
| `private, no-store` | Partial | It is superseded as the tree grows |

**The status.** A `400` points back at the URL: the `level`, the `index`, or the partial-tile width is malformed. For an organization whose log already exists, a `404` has two readings. The position may lie past the current tree size. Alternatively, the URL carried `.p/{width}` and the tile has filled since, in which case the full tile exists although the partial request failed. The client has to make that second request itself. tlog-tiles specifies the fallback, and standard clients already perform it.